Dana, an analyst at a logistics firm on a Claude Team plan, wants Claude to split her requests into parallel cloud threads, as it does for a relative with a personal account. She also worries that her team's established workspaces will change overnight.

The feature is the new version of Claude projects, and it's in beta on Team and Enterprise plans, where owners control whether it's on. To check, Dana clicks "New project" in chat or Cowork. Users who have the new version see a Project coordinator switch there. If the switch is missing, an owner of her organization is the person to ask.

Her second worry is unfounded. On Team and Enterprise plans, existing projects stay on the current version unless their creator upgrades them, so a project Dana created changes version only if she upgrades it.